A limiter type such as `requests_per_minute` is the unit at which a Claude workspace overrides its organization's rate limits. A group can thus appear in the default Rate Limits API workspace response with a partial `limits[]` list, and each type left out takes the organization's value. In Anthropic's example below, `output_tokens_per_minute` is absent, so it is inherited.

```json
"limits": [
  { "type": "requests_per_minute", "value": 1000,
    "org_limit": 4000, "source": { "type": "workspace" } },
  { "type": "input_tokens_per_minute", "value": 500000,
    "org_limit": 10000000, "source": { "type": "workspace" } }
]
```